Stage 1 (Default Attack Surface Reduction) of the attack-surface-analysis skill, part of the Claude Security plugin for Claude Code, sets a strict standard of proof for reachability. Claude is told never to assert that code is reachable on the basis of file names, docs or configuration intent. It must trace the actual code path from the entry point to the candidate code and record that path. Ordering facts, such as parse-before-check (input parsed before the code checks whether that input type is enabled), have to be confirmed in the code before Claude claims them.